**Unsticking a primary thread that is `running` without progress**

Sending a message or an interrupt is the way to move a primary thread that shows `running` after a non-budget stop while nothing advances and no call waits on you. In Claude Managed Agents (beta) with async tools, leaving it alone for a few hours yields a `session.error` event, and the thread idles with `retries_exhausted`. The cause is scripts that the server paused because the agent has much unread output. Subagent threads don't hang this way, nor does the primary thread after an `exhausted` error from outside a model request: the server ends those paused scripts.